`clinical-trial-forecast/prompts/sim_brief.md` is the simulation brief of the Clinical Trial Forecast skill in the anthropics/life-sciences GitHub repository. It is a prompt template with placeholders for trial-specific details. Its opening lines hold six of them:

```
Model: {{target_description}}.
Technical success: {{success_definition}}.
Project: {{indication}} · asset: {{asset}} · report goal: {{goal}} · decision: {{decision}}.
```

These cover the model to build, the definition of technical success, the indication, the asset, the report goal and the decision. A seventh placeholder, `{{n_sims}}`, appears later in the run command and stands for the number of simulations.